**`actions/create-github-app-token@v1` in a Claude Code Action workflow**

`actions/create-github-app-token@v1` generates the token when a Claude Code Action workflow uses a custom GitHub App. It runs as the first step, with `id: app-token`, and reads the app's ID and private key from repository secrets. The `anthropics/claude-code-action@v1` step then takes that step's output as `github_token`, next to `anthropic_api_key`.

```yaml
steps:
  - name: Generate GitHub App token
    id: app-token
    uses: actions/create-github-app-token@v1
    with:
      app-id: ${{ secrets.APP_ID }}
      private-key: ${{ secrets.APP_PRIVATE_KEY }}

  - uses: anthropics/claude-code-action@v1
    with:
      anthropic_api_key: ${{ secrets.ANTHROPIC_API_KEY }}
      github_token: ${{ steps.app-token.outputs.token }}
```